**How to start debugging with Claude**

These steps follow Anthropic's October 28, 2025 article "Fix software bugs faster with Claude," which describes a quick route through Claude.ai and a deeper route through Claude Code.

**1. Get a first analysis in Claude.ai.** Claude.ai is a free web interface that needs no setup and can be reached from any browser, desktop or mobile device. Anthropic recommends it for quick error analysis, for generating hypotheses about a bug's cause, and for making sense of stack traces, which show where code failed.

**2. Paste the error or describe the bug.** The article said that doing so brings instant analysis from Claude Sonnet 4.5, which it described as Anthropic's most intelligent model yet, with actionable insights arriving in seconds.

**3. Install Claude Code when the bug calls for a deep codebase investigation.** Claude Code is Anthropic's command line tool for agentic coding. One command installs it:

```
npm install -g @anthropic-ai/claude-code
```

It is then launched inside the project:

```
claude
```

**4. Describe the issue and work through it with Claude.** After installation, the developer explains the problem at hand and partners with Claude on three tasks: analyzing the entire codebase, tracing problems across multiple files, and implementing targeted fixes. According to Anthropic, Claude Code handles the investigation, and the developer stays focused on building.